Gareth, a statistical geneticist at an academic research institute, is investigating variants associated with early onset Alzheimer's disease. He has been assembling a literature table on PSEN1 by hand, trying to track which genome-wide association studies (GWAS) exist, which populations they studied, the most likely causal variants and how the findings compare.

For browsing genetic studies like these, he can use Claude's Open Targets connector, which queries the Open Targets Platform. A suitable opening prompt is:

```
Do you have any GWAS evidence for PSEN1? What studies are there?
```

The Platform can provide a list of studies and credible sets containing PSEN1, with variant-level information, study metadata and links to the original publications. Gareth is not limited to that first answer: he can go on to query the information in those studies and credible sets further.